The session child in a Claude Code self-hosted environment is the Claude Code process that a runner spawns to run one cloud session. It holds the session's event stream to `api.anthropic.com`, and it makes its own outbound calls for model inference and for git commands run during the session. When the session uses Anthropic-managed git, the child also opens a WebSocket connection to `api.anthropic.com` that carries github.com traffic from `git` and `gh`; a self-hosted Agent Proxy, where used, relays that traffic instead. The feature is in public beta on Team and Enterprise plans, off by default.